A help desk technician at an insurance broker gets a ticket from an underwriter who couldn't link her work Microsoft 365 account to Claude. Sign-in failed with this text:

"This corporate identity belongs to an Enterprise that manages access through their own Claude account. Sign in to your organization's Claude account to use this connection."

The technician asks the admins, who received no alert. Both details match the Claude Enterprise setting "Restrict verified-domain connectors to your enterprise." It blocks Claude accounts outside the Enterprise organization from connecting supported services with an email address on a verified domain, and a restricted connection fails at sign-in with that message. The setting doesn't notify admins; only the person attempting the connection sees the failure. The underwriter should sign in to the organization's Claude account and make the connection there.